**Q: I'm new to Managed Agents tracing and want a dashboard of outcome grading: which outcome, which attempt, the tokens spent, and why the grader decided what it did. Is that in the spans?**

All four are on the `anthropic.session.outcome_evaluation` span, which the Claude API emits in OpenTelemetry traces for Managed Agents sessions:

- **Which outcome:** `anthropic.session.outcome.id`, a `string` with the ID of the outcome that the iteration evaluates.
- **Which attempt:** `anthropic.session.outcome_evaluation.iteration`, an `int` with the iteration number.
- **Tokens:** the four `gen_ai.usage.*` token usage attributes.
- **Why:** `anthropic.session.outcome_evaluation.explanation`, a `string` with the grader's explanation of the result. It is plain text and is marked as a Content attribute.